"Past due notice: Invoice #1038 — USD 450 (47 days overdue)" tells the recipient which invoice is unpaid, how much is owed and how late the payment is, all in the subject line. The pattern is a fixed opening phrase followed by invoice number, amount and days overdue. It heads the sample email to a fictional repeat late payer in `firm-reminder.md`, a reference example for the invoice-chase skill in Anthropic's Small Business plugin.